A four-person team runs a translation service for e-commerce listings on the Claude API, with a standalone Claude Console organization that has no parent above it. They track account changes in a hand-edited spreadsheet that is always out of date, and want a script to read events directly.

The Compliance API's Activity Feed covers this, and for an eligible standalone organization setup takes two steps:

1. An organization admin opens the **Compliance** page at `platform.claude.com/data-controls/compliance` and turns on the **Compliance API** toggle. The change takes effect immediately and starts activity recording.
2. The admin creates a new Admin API key (`sk-ant-admin01-...`) at `platform.claude.com/keys/admin-keys`. Admin API keys reach the Activity Feed.

The team skips Compliance Access Keys, which are available only to organizations in a Claude Enterprise tenant. The new key goes into their secrets manager for the script to use.